Not every organization-level task on Claude Platform starts from the same `ant` CLI login. An administrator who wants an Admin API access token normally runs `ant auth login --profile admin --admin` and exports the result as `ANTHROPIC_AUTH_TOKEN`. One case calls for signing in another way, and that case is organization webhooks. Anthropic describes the separate steps under the heading "Sign in for organization webhooks".